For hands-off work in Claude Code, where Claude proceeds without the user approving each step, there is a mode that puts a second model on watch. This model, a classifier separate from Claude, examines most actions ahead of execution and checks whether they go further than the request called for. The permission mode to reach for when that combination of independence and intent checking is wanted is Auto.